**Reading Claude Code's own verdict without prompting the user**

A mod may want to know whether Claude Code would allow a tool call, ask about it, or deny it before choosing its own answer. That verdict is available as an object with `decision` set to `allow`, `ask`, or `deny`, and obtaining it doesn't bring up a permission prompt. A JavaScript hook gets it by calling the next handler with `await next(e)` while handling the `tool.check` event.

```javascript
on('tool.check', async ($, e, next) => {
  const decided = await next(e)
  return decided
})
```